A founder with no law degree wants help reviewing an agreement and asks whether Anthropic's corporate-legal plugin will lock him out of features or simply tell him if he can sign.

It does neither. When a user identifies as a non-lawyer, with or without attorney access, the plugin's cold-start-interview skill tells Claude to explain that every feature remains available: research, review, drafting and tracking. One thing that changes is the framing. Outputs are presented as research for attorney review, not as verdicts. In place of "GREEN — sign it," the founder gets "here's what I found and here are the questions to ask before you sign." The skill's stated reason is that this is "more useful than a green light you can't be sure of."

Claude is told to give this explanation once, during setup, and not repeat it on every output.